# Checklist: before relying on a scheduled deployment

A scheduled deployment has a Claude Managed Agents agent start sessions on a recurring cron schedule. Work through these checks before depending on one.

- **Confirm the platform and header.** The Claude API, Claude Platform on AWS, and Claude Models on Google Cloud (Anthropic managed) all support scheduled deployments. Whichever model you use, the feature is in beta, and `managed-agents-2026-04-01` is the required beta header.

- **Know how data is handled.** Each run creates a session, and a session is stateful: its transcript is kept until you delete it. Zero data retention (ZDR) does not cover Managed Agents, apart from self-hosted Managed Agents under Legacy ZDR. No Managed Agents sub-feature is HIPAA eligible. These terms apply to `/v1/agents`, `/v1/sessions` and `/v1/environments`.

- **Test with a manual run.** The `run` endpoint creates a session at once, so you can try the deployment before committing to its schedule. With the Python SDK:

  ```python
  run = client.beta.deployments.run(deployment.id)
  ```

  The attempt is stored as a deployment run with `trigger_context.type: "manual"`.

- **Plan for agent edits.** A deployment stays on one version of its agent, so later changes to the agent do not reach it automatically. To adopt the newest version, update the deployment and pass the same agent ID in `agent` (`Agent` in C# and Go).

- **Choose the right off switch.** Pausing can be undone by unpausing. Archiving with `client.beta.deployments.archive(deployment.id)` is terminal, since it ends the schedule and blocks all further modification.